Suppose the Messages API can't accept a file, an image, a URL, or a document during a Claude Managed Agents session with async tools (beta). The primary thread treats an error about such input as a stop. A subagent's thread is handled differently, since the server ends its scripts and closes their calls there. The error behind that subagent behavior is a `session.error` event with `retry_status` of type `exhausted`, known as an `exhausted` error.